**Telling Delete Spend Limit which limit to remove**

The Claude API identifies the spend limit to be deleted by its ID, which the caller places in the request URL. In the beta Delete Spend Limit endpoint, that ID is a string appended after `/v1/organizations/spend_limits/`, and the path parameter that carries it is named `spend_limit_id`. No other path parameter exists for this endpoint. In a shell request the value can come from a variable:

```bash
curl https://api.anthropic.com/v1/organizations/spend_limits/$SPEND_LIMIT_ID \
    -X DELETE \
    -H 'anthropic-version: 2026-10-21' \
    -H "Authorization: Bearer $ANTHROPIC_API_KEY"
```